**Could someone walk me through the back-and-forth for one slow async tool call? I can't picture how many requests it takes or when my app actually waits.**

Take a Claude API coding agent with a custom `run_tests` tool that needs 4 minutes, plus the wait tool, which lets Claude wait for a result. This example uses three requests. In the first, you send the user's task and Claude calls `run_tests`. In the second, sent right away, you add a `tool_result` with `status: "running"`; Claude says the tests are running and calls `wait`. Your application then holds that `wait` call unanswered until the tests finish. The third request adds a result for `wait` and a second result for `run_tests` with the outcome, and Claude reports which test failed.